The environment key in the claude-quickstarts OpenShell demo is the credential that the host uses to poll its self-hosted Claude Managed Agents environment, and it never enters a sandbox. Each worker, the `ant beta:worker run` process inside an NVIDIA OpenShell sandbox, receives a different credential instead. That credential is the token for the worker's own session, and it is piped to the worker over stdin.